**Q:** New to this. How can I tell what share of our traffic Inference hooks are inspecting? One record just says null.

**A:** The field you want is `rollout_percentage` on the `inference_hooks_config_updated` activity, which the Claude Compliance API returns from `GET /v1/compliance/activities`. It is the percentage of requests and uploads, from 0 to 100, that Inference hooks inspect after that configuration change. A value of 0 disables inspection.

`null` is different from 0. It means that this update did not change the percentage, so that record tells you nothing about the rollout level. To find the value that applied, look for the latest earlier `inference_hooks_config_updated` activity in which `rollout_percentage` holds a number.